**Subagents in a Claude Managed Agents session inherit the coordinator's model, right? So an Opus lead means an all-Opus team?**

That isn't how a rostered specialist works. Each agent in a Managed Agents multiagent team (beta) sets its own `model` when it is created with `client.beta.agents.create` in the Python SDK. Its thread, the isolated conversation in which it runs, takes the model from that agent's config.

An engineering team can therefore mix models:

| Agent | `model` |
|---|---|
| Engineering lead | `claude-opus-5-6` |
| Concurrency reviewer | `claude-sonnet-5-6` |
| Test writer | `claude-sonnet-5-6` |

In this setup the lead on `claude-opus-5-6` makes the change and keeps the design decisions and final summary, while the two specialists on `claude-sonnet-5-6` review the changed files and write tests.